**Retry policy for `auth.claude.com` PAR/token responses that have no usable `error` string? Currently retrying every 5xx through my HTTP client.**

That policy needs changes. For Claude Platform OAuth (beta), when the pushed authorization request (PAR) or token endpoint responds without a string `error`, apply the first matching rule:

1. The request was a refresh: follow the failed-refresh procedure, regardless of status.
2. `501`: Anthropic has switched the endpoint off, so don't retry.
3. `429` or `5xx`: retry with backoff, and if a `retry-after` header is present, wait at least that long.
4. Anything else: treat your request as faulty.

Order matters, since `501` is also a `5xx`. Issue retries from your own code, because an HTTP client's automatic retry logic might not fire for these responses.